After a `wag` credential is created in Claude Managed Agents, work remains on the MCP server's side: its authorization server has to be told about your organization, and your agents need to be given access. No single location applies to all servers. Search the server's admin settings or documentation for accepting workload authorization grants, the by-request Claude API beta involved here. Enter the complete URL returned with the credential; this step is registering the issuer.